A helper function in a meeting-notes product adds the same quick-reply flag to every outgoing call, wherever the customer hosts it. For Claude Fable 5.2, the helper needs to branch by platform.

The flag is `speed: "fast"`, which requests fast mode:

- Claude API: keep it in Messages API requests.
- Claude Models on Google Cloud (Anthropic managed): keep it.
- Claude Models on Google Cloud (Google managed): keep it. Google Cloud sets the prices there.
- Claude in Microsoft Foundry: fast mode is supported for deployments hosted on Anthropic and has its own model ID. Send requests to a `claude-fable-5-2-fast` deployment and omit `speed`.
- Claude Managed Agents: remove it.

The helper must also strip `speed: "fast"` on any other platform or hosting option where the fast mode availability list doesn't include the model being moved to.